# Messaging between Claude Code sessions: the inbound and outbound controls

Claude can send a message from one Claude Code session to another with `SendMessage`. Two settings govern that traffic, one on the receiving side and one on the sending side.

## Receiving: `crossSessionInbound`

This string setting decides what a session does with incoming messages, such as a `SendMessage` message from another session.

| Value | Result |
| :- | :- |
| `"accept"` | The message is delivered to Claude |
| `"hold"` | A notice is shown and the message is not delivered |
| `"refuse"` | The message is discarded |

With no value set, Claude Code makes the decision separately for each message. A developer who wants to see that a message arrived, while keeping it away from Claude, writes this in `settings.json`:

```json
{
  "crossSessionInbound": "hold"
}
```

Claude Code looks for the key first in managed settings (the settings an organization deploys), then in the `--settings` flag, then in user settings, and it uses the first value it finds. If all three are silent, a `hold` or `refuse` from the project's files takes the place of the per-message default.

## Sending: `isolatePeerMachines`

The Boolean `isolatePeerMachines` covers outgoing messages that would leave the machine. When it is `true`, Claude's `SendMessage` cannot reach one of your sessions on another machine until you explicitly approve it. `bypassPermissions` mode does not suppress this prompt.

```json
{
  "isolatePeerMachines": true
}
```

The key is unset by default, which means cross-machine messages skip this approval. The approval step needs Claude Code v2.1.224 or later.